A tutoring app for high school chemistry has a list of complaints about its Claude-powered helper. Answers ignore the house format, the helper confuses the student's work with the teacher's rubric, and one request tries to grade, explain and plan a lesson all at once. The developer assumes that each problem means hunting down a separate guide.

One page covers the ground. Anthropic documents all of its prompting techniques for Claude in "Prompting best practices." Among them are:

- clarity
- examples
- XML structuring
- role prompting
- thinking
- prompt chaining

The address is https://platform.claude.com/docs/en/build-with-claude/prompt-engineering/claude-prompting-best-practices, and Anthropic describes it as the living reference to start from. The developer can read through these techniques with the complaint list beside her, choose candidates for each problem, and test every change against the app's success criteria.